# Design note: the two shortcuts behind quick entry

Quick entry in Claude Desktop on Mac is driven by two separate keyboard shortcuts. One opens the text box for chatting with Claude from any app, and the other starts voice dictation. Each has its own setting and its own set of choices.

**Quick access shortcut.** This setting controls the key that opens quick entry. It has three options: Double-tap Option, which is the default; Option + Space; and a custom keyboard shortcut of your choosing. The alternatives are useful when the default conflicts with another application.

**Voice shortcut.** The dropdown beside this setting also has three choices. You can enable Caps Lock for voice input, assign a custom keyboard shortcut, or disable the shortcut entirely. Voice dictation itself requires macOS 14 or later.

**Why voice starts switched off.** The dictation shortcut is optional and disabled by default, and the reason is the key it uses: once enabled, it takes over Caps Lock. Turning it on is therefore a deliberate step. During setup, that means checking **Turn on shortcut** in the voice dictation prompt and clicking "Continue." Someone who wants dictation but also wants to keep Caps Lock can choose the custom shortcut option instead.

**Where both settings live.** Open Claude Desktop and go to **Settings > Desktop app**. The older Settings layout places the same controls in **Settings > System**, under **This computer**. From there, the quick access shortcut, the voice shortcut, or both can be turned off at any time.